The gardening co-op where Anselm volunteers has its own article lookup. His chatbot takes the top hits and pastes them into the prompt with homemade dashes separating each article's name, origin and text.

The beta Claude Messages API (`POST /v1/messages`) has a content block made for such hits. A search result block has `type: "search_result"`, a `content` array of text blocks, a `source` string and a `title` string. It also accepts an optional `citations` config and an optional `cache_control`.

```json
{
  "type": "search_result",
  "source": "https://example.com/tomato-blight",
  "title": "Spotting tomato blight",
  "content": [{"type": "text", "text": "Look for brown patches on lower leaves."}],
  "citations": {"enabled": true}
}
```

Anselm builds one block per article and places them in the message's `content` array. Inside each block, `content` must be an array of text blocks.